If calls from Anthropic to an organization's Inference hooks endpoint, the service that allows or denies inspected requests, fail past a threshold, inspection is suspended so that live traffic is protected. The mechanism is a circuit breaker, and it trips automatically. In the Claude Compliance API, `GET /v1/compliance/activities` reports this event under the type `inference_hooks_circuit_breaker_tripped`.